Table cells on an extra hillclimb results page double as links to evidence. Each cell links to its trace file wherever such a file exists, so a number can be followed back to what produced it. The page is a static HTML file built beyond `report.html` for an eval hillclimb, in which variants (versions) of a Claude app are tried round by round and scored on a set of eval cases.